**The wrong model keeps returning in Claude Code**

If the Claude Code CLI returns to the wrong model again and again, some setting still holds an old value. A model can be set in several places, and those places have a priority order. Work through them in that order and delete the outdated entry. The cause of this recurring form of "There's an issue with the selected model" is a stale model ID.